ZSky, listed as a plugin on the Claude marketplace, can set a user's product cutout on a backdrop, according to its listing. The same listing names four more utilities: producing images at exact sizes, converting files, making contact sheets and keeping a reusable brand kit. All of these belong to the plugin's role of finishing images the user already has.